`permissions.disableBypassPermissionsMode` is a Claude Code setting that lets administrators block `bypassPermissions` mode, the permission mode that turns off most permission prompts and safety checks. To apply the block, an administrator sets the key to the string `"disable"` in managed settings. Most tool calls run unreviewed in that mode, so prompt injection or unintended actions could go unchecked in it.